`permission_error` is the error type in the 403 response that the Compliance API returns when a Console Admin API key calls a content or directory endpoint, such as chats or files. The message names the scope the endpoint family requires, and only a Compliance Access Key created in claude.ai can carry that scope. Listing chats returns:

```json
{
  "error": {
    "type": "permission_error",
    "message": "Missing required scopes. Got: ['api:admin', 'read:compliance_activities'] Needed one of: ['read:compliance_user_data', 'read:org_audit']"
  }
}
```